Comparing one prompt's size on two Claude models is a useful step before a migration, since tokenizers can differ: Claude Fable 5.2 counts roughly 30 percent higher than models before Claude Opus 4.7, depending on the content. On the Claude API, the request can be counted once per model and the two `input_tokens` values compared, because the Messages API's token counting feature is available there with all models.